**Q: I've heard `isTextBox: true` in `pptxgenjs` changes nothing visually and is really there for screen readers. True?**

True. Anthropic's `pptx` skill (anthropics/skills) says every `addText` call without a `placeholder` needs `isTextBox: true`. Without it, the shape lacks `txBox="1"`, and screen readers announce the text as a "graphic" instead of a text box. Setting it causes no visual change.

Two related rules concern text. Text boxes have built-in internal padding, so set `margin: 0` whenever the text must align with a shape, line or icon at the same x position. Speaker notes never belong in a text box on the slide. They go in this call, as plain text, once per slide:

```js
slide.addNotes("...")
```